**Running plugin marketplace checks on a local machine**

Checking a Claude plugin marketplace outside GitHub Actions starts with five exported variables: `ACTION_PATH=.github/actions/validate-plugins`, `VALIDATE_TMP=/tmp/validate-plugins`, `BASE_REF=origin/main`, `MARKETPLACE_PATH=.claude-plugin/marketplace.json` and `ALLOWED_HOSTS="github.com gitlab.com bitbucket.org"`. Next, `mkdir -p "$VALIDATE_TMP"` creates the directory. The scripts are then invoked with bash, beginning with `bash $ACTION_PATH/scripts/00-detect-changes.sh`. This is the local procedure for the `validate-plugins` action in the GitHub repository anthropics/claude-plugins-community.